A web engineer at a retailer maintains price and sale pages in many languages, and she wonders whether an AI agent could build and check them without asking her to approve every step. Anthropic's August 7, 2026 article on Claude Code auto mode describes a team that did this. Adobe's merchandising platform team keeps pricing and promotional pages on Adobe.com accurate and current across 90+ countries and 30+ languages. It built an agentic loop to build and verify those pages and ran the loop in auto mode, so that engineers receive finished pull requests (PRs) for review. Auto mode replaces permission prompts with a classifier that checks each tool call and is targeted at blocking actions that are irreversible, destructive, or aimed outside the user's environment. In Adobe's setup, engineers still review the finished PRs.